A finished deliverable saved into a folder on your own computer, after Claude has planned the job, stepped through it and used the necessary files and tools, is the result of a short setup. You choose the folder, link apps such as Gmail, Slack, Google Drive and your calendar, and explain the work you want completed. That sequence is how you use Claude Cowork in the Claude desktop app.